Before a voice agent on the Synthflow platform is deployed, its prompt may contain contradictions, lack needed context, have problems with tool/action alignment, or leave gaps in escalation. Checking a prompt for those four issues ahead of deployment is the job of one of the two skills in the Synthflow plugin for Claude. That skill's name is prompt-review.